An organization may have legacy zero data retention (Legacy ZDR) enabled for eligible Messages API and Token Counting API features and still use a Claude product that the arrangement does not reach. Eligibility differs by product, and the exclusions include the Claude Console and the Claude consumer plans. Also on that list, described by Anthropic as not ZDR-eligible for now, is Claude for Excel.